**Q: .NET, Claude API. Any common parent for client-side errors only, so I skip server errors?**

Yes: `Anthropic4xxException`. In the Anthropic C# SDK, every exception class for a 4xx status also inherits from it, including `AnthropicBadRequestException` (400) and `AnthropicNotFoundException` (404). Statuses of 500 or higher use a different class, `Anthropic5xxException`.

Remember that 429 is a 4xx status too. `AnthropicRateLimitException` usually calls for backing off and retrying, so catch it before the shared parent.

```csharp
try
{
    // call the Claude API
}
catch (AnthropicRateLimitException)
{
    // 429: back off and retry
}
catch (Anthropic4xxException)
{
    // remaining 4xx errors
}
```